**Q: I'd expect compaction timing to be one global number. Is that how self-hosted Claude Managed Agents handles it?**

It is set per model. `compaction.triggers` maps each model ID to the context size, in tokens, at which a turn on that model compacts its history. By default, the trigger is about 90% of each model's context window, so the default also varies by model.

```yaml
compaction:
  triggers:
    acme-sonnet: 100000
```

Replace `acme-sonnet` with your own model ID. Two rules apply: the minimum value is `50000`, and each model that you name must support compaction. The setting has no environment variable, so it goes in the settings file, which is `compose.config.yaml` on Docker Compose or the chart's `server.config` value on Kubernetes. Restart the servers afterward.